Lists and saved searches each have their own tools in a B2B sales plugin for Claude. Saved searches have a create and delete pair, `create_saved_search` and `delete_saved_search`. Lists have the same pair, `create_list` and `delete_list`, plus `get_lists`. The tool `get_my_companies` sits beside them. These six names come from the claude.com marketplace listing for Seamless, the plugin from Seamless.ai.